Text from Claude shows up late and in lumps in a terminal log-analysis assistant, even though its Rust code prints each fragment the moment it comes in. The engineer who wrote it expected a smooth, typing-like display.

With the Claude API Rust SDK, the pattern for live output is to print each text delta (a new piece of streamed text) and flush standard output right after. That takes an import of `std::io::Write`, then `print!("{text}")` followed by `std::io::stdout().flush()?`:

```rust
use std::io::Write;

let mut stream = client.messages().create_stream(params).accumulate().await?;
while let Some(event) = stream.try_next().await? {
    if let Some(text) = event.text_delta() {
        print!("{text}");
        std::io::stdout().flush()?;
    }
}
```

The flush sits inside the `if let` block, so it runs once for every text delta, and each piece of the log analysis reaches the terminal as it arrives.